**How do I give Claude Code command-line flags when it runs inside GitHub Actions? I can't find a separate input for each one.**

Use the `claude_args` input. In Claude Code GitHub Actions, inputs are the keys under `with:` in the `anthropics/claude-code-action` step, and `claude_args` is the one that forwards arguments to the Claude Code CLI. It accepts any Claude Code CLI argument, and you write the arguments as a single string:

```yaml
- uses: anthropics/claude-code-action@v1
  with:
    claude_args: "--max-turns 5"
```

The input is optional. Commonly used arguments include `--max-turns`, `--model`, `--mcp-config`, `--allowedTools` and `--debug`, but you aren't restricted to those five.